A law school clinic may want student work held back until the supervising professor has signed off, so that nothing reaches a client or a court unapproved. In clinics set up with the "formal review queue" supervision style, Anthropic's Claude for Law School Clinics plugin provides that holding place. Student output sits in a queue until the professor approves it. The piece that does this is the `supervisor-review-queue` skill, found under `legal-clinic` in the `claude-for-legal` repository on GitHub.